Members of a Claude Team or Enterprise organization start a project on the new version by choosing Projects in the sidebar and then "New project." They can do so on the web, in Claude Desktop, or in Claude Mobile. The feature, a public beta, first has to be on for the organization, and the setting that an owner switches on for this is called Project coordinator.